In the logs of an agent he runs for a design studio, Kenji sees the model try to load a workflow, receive a "not allowed" error, and only then get on with the job. A user had switched that workflow off, yet the model could still see it listed.

The fix in his Agent Skills integration is to filter the skill catalog, the list of skills shown to the model. Skills are commonly excluded when the user has disabled them in settings, when a permission system denies access, or when the skill has opted out of model-driven activation, for example through a `disable-model-invocation` flag. Filtered skills should be hidden from the catalog entirely rather than listed and then blocked at activation time. Once Kenji removes them from the list, the model has no entry prompting it to waste turns on skills it can't use.